`list-keys` is the `cma-server-admin` subcommand that shows an environment's keys after a database restore of self-hosted Claude Managed Agents. These are the keys that workers authenticate with. Run it from the old archive's top directory, piping in your API key:

```bash
echo "$ANTHROPIC_API_KEY" | ./cma-server-admin list-keys \
  -base-url http://127.0.0.1:8400 -env env_01595EKxaaTTGwwY3kyXdtbs \
  -key-file - -all
```

Each run covers the environment passed as `-env`. Get the IDs from `ant beta:environments list` and run the command once per ID so that every environment is checked.